A museum's exhibition designer has lost the photo files behind an old catalogue and has only the finished PDF. She wants the pictures out quickly and without a drop in quality. The pdf skill's reference (REFERENCE.md) in Anthropic's anthropics/skills repository gives two methods for extracting figures and images from a PDF, and it names the one that uses `pdfimages` as the fastest. `pdfimages` is a command-line tool from poppler-utils, and with the `-all` option it extracts all images at original quality.

```bash
# Extract all images with original quality
pdfimages -all document.pdf images/img
```

She replaces `document.pdf` with the name of her catalogue file. The other method in the reference renders each page with pypdfium2 and then applies image processing.